**A mod's drawing doesn't show up in Claude Code**

When a pane or other drawing from a mod is missing, inspect the element tree returned by its `ui.render` hook for two mistakes: an unsupported prop, or a child inside an element where no child belongs. Either one makes the hook fail. Suppose a mod called `my-mod` returns the `Text` below in a pane. The mod and the violated rule then appear in a `hook skipped` line.

```javascript
Text({ bogusProp: true, children: ['Count: 0'] })
```

```text
my-mod: ui.render hook skipped: returned the wrong shape (a tree Pane refuses: Text prop "bogusProp" is not allowed)
```